`chain_coverage.py` is a script in Anthropic's single-agent-loop-kit that checks eval coverage of agent chains:

```bash
python3 <skill folder>/scripts/chain_coverage.py <traces file> .claude/hillclimb/<flow> baseline --exclude <router>
```

It lists each set of agents that run together in production, the tasks that ran that whole set in the baseline, and whether they pass. If there is no trace export, the kit's skill says to take the chains from the router's rules and the prompts that mention other agents, and to say they are inferred.